**`outcome` and `mcp_server_name` on `mcp_server_managed_auth_token_exchanged`**

`outcome` is an optional string (or null) on the `mcp_server_managed_auth_token_exchanged` activity, which the Claude Compliance API returns from `GET /v1/compliance/activities`. The activity records a user's attempt to obtain an access token for an MCP server through enterprise managed authorization (auto-connect). `outcome` reads "success" when the token exchange succeeded and "failure" when it was rejected. A companion field, `mcp_server_name`, is also optional and holds the server's display name as it stood at the time of the exchange, when that name is available.

```json
{
  "type": "mcp_server_managed_auth_token_exchanged",
  "outcome": "success"
}
```